**Q: Why did Panther go through Amazon Bedrock for Claude?**

Security and privacy drove the decision, according to Anthropic's case study on Panther, a security monitoring platform for the cloud. Founder Jack Naglieri said: "The biggest thing is privacy and the single tenancy nature of Panther. It gives customers a way to access Claude foundation models directly through Amazon Bedrock." Single tenancy here means that each customer has its own isolated deployment. The case study says each customer's security data stays within that customer's own AWS environment, never traversing the public internet and never being exposed to shared infrastructure.